**The `prior-auth` skill**

`prior-auth` is a skill in Anthropic's Claude for Healthcare plugin, found at `skills/prior-auth`. Its listed audience is payers and providers. The skill reviews prior authorization requests, and it does so with clinical documentation synthesis, drawing the relevant clinical records together as part of the review. Because the plugin is experimental, its README says it should not drive coverage decisions without qualified human review.